A developer who writes direct HTTP requests to `GET /v1/organizations/analytics/usage` or `GET /v1/organizations/analytics/cost` on Claude Platform has to attach two headers each time: `anthropic-beta: analytics-usage-cost-2026-08-24` and `anthropic-version`. Calls made through the SDK or the `ant` command-line tool carry the pair automatically. The beta header is required because these endpoints belong to the Usage and Cost Analytics API, which has beta status.